**Q:** I opened Claude Desktop this morning and one of my scheduled tasks now runs in the cloud. Our company just switched from a cloud provider to Claude Enterprise. Did I click through a prompt without noticing?

**A:** You didn't miss a prompt, because Claude Desktop doesn't show one. The move happens in the background, you aren't asked first, and you see the change in the app only afterward. It can happen to scheduled tasks in the Claude tab that are on, migrated ones included, when you're able to run tasks in the cloud, for example because **Chat and Cowork unified** is on for you. The tasks then run in your Claude Enterprise organization. Organizations with the HIPAA configuration applied don't have any tasks moved.